**What columns should I plan for in a spend limits export?**

*I'm designing a spreadsheet of member limits for our Claude Enterprise organization from the List Effective Spend Limits endpoint. What does each row give me?*

Every row in the `data` array of `GET /v1/organizations/spend_limits/effective` carries nine fields: `actor`, `amount`, `auto_raise`, `currency`, `period`, `period_to_date_spend`, `scope`, `source` and `spend_limit_id`. The `amount` is the effective limit, or `null` when no limit applies for that row's `period` (`daily`, `weekly` or `monthly`). Spend so far in the period is in `period_to_date_spend`, and `currency` is the unit for both figures. The `source` tells you which scope the limit was inherited from. Note that `actor`, `scope`, `source` and a non-null `auto_raise` are nested objects. This beta Claude API endpoint does not support Claude Console organizations.